Shared default parameters are worth checking before a client asks the Claude API for a conversation summary. If a helper function stamps `context_management` on every outgoing call, the summarizing call needs a path that omits it, because the two features must not share a request. The field it conflicts with is `compaction`, which requests on-demand compaction under the beta `compact-2026-09-04`.